**Last month I could make Claude API keys, and today the button's gone. I haven't changed anything. What would explain that?**

Two things can leave the **Create key** button in the Claude Console missing or disabled. One is your role: creating a Developer API key, the secret your code uses to call the Claude API, requires a role that allows it. The other is an organization-level choice, because an organization admin can turn off key creation.

Neither depends on something you did yourself, so ask an organization admin whether your role currently permits creating keys and whether key creation has been switched off. Keep in mind that Claude Platform also has authentication methods that don't use a key, so you might not need one.